**Checking for a Claude Academy badge and the enrollment date**

Whether a member holds the badge for a Claude Academy course can be read from one value: null means no badge, and an RFC 3339 timestamp gives the time it was issued. That value is `badge_issued_at`. The time of the member's first enrollment in the course, in the same format, is `created_at`. The Claude API's List Academy Enrollments endpoint returns both on every enrollment. It is restricted to Claude Enterprise organizations that have not enabled HIPAA readiness and needs an Admin API key scoped `read:academy`.

```json
"created_at": "2026-12-03T16:20:00Z",
"badge_issued_at": null
```